**Q: Okay, so the numbers are all updated, great, but my boss will just ask "so what?" Does the model-update skill in anthropics/financial-services write up any kind of takeaway?**

It does, in Step 5, "Summary & Action". The skill calls for a one-paragraph estimate change summary covering what changed, why, and what it means for the stock, and it asks: "Is this a thesis-changing event or noise?" The step then addresses whether to maintain or change the rating, the new price target (if it changed) with its methodology, and the upside or downside to the current price.

Anthropic states that the repository's agents draft work for review by a qualified professional and do not make investment recommendations, with every output staged for human sign-off.